Clinical Trial Forecast is installed from a zip file named `clinical-trial-forecast-<version>.zip`, available in the releases of Anthropic's `anthropics/life-sciences` repository. An individual opens Claude Science, goes to Settings > Skills > Add skill > Upload a skill, and chooses that file. For an organization, an admin uploads the same zip in claude.ai under Organization settings > Plugins & skills > Upload a skill. The organization route also requires that the Skills switch on the Policy tab be on.